**Briefing: the Triple Whale plugin for Claude**

The Claude marketplace on claude.com carries a plugin called Triple Whale, presented under the line "Analyze your real-time data across every channel." The plugin connects Claude to Triple Whale. Once the two are connected, a user can put questions about the business to Claude in plain language, and those questions can reach across every channel.

**What a user can do with it.** The listing names four kinds of work. A user can pull KPIs (key performance indicators), compare one channel with another, break down performance, and understand what changed and what is driving results. According to the listing, all of this is done without writing SQL, the query language used to retrieve data from databases, and without switching between dashboards.

**Where the answers come from.** The listing says that every answer is grounded in the user's own Triple Whale data. It also says that answers are scoped in three ways: to the user's store, to the user's timezone and to the user's currency. The stated result is that Claude "works from the same source of truth your team already trusts."

These descriptions of capability and grounding are claims made in the plugin's marketplace listing, which offers an "Add to Claude" link for the plugin.